A thread that shows `running` can still have a call that needs your answer. For that reason, a client that comes back after a dropped connection and reads only the latest idle event might miss pending work. In Claude Managed Agents with async tools (beta, header `managed-agents-2026-04-01`), the fix is to go through the tool calls in the event history as part of the reconnect.